Anthropic's zero data retention (ZDR, meaning Legacy ZDR) and HIPAA readiness arrangements do not cover every way of running Claude on a cloud. Their reach on Amazon Bedrock and Google Cloud follows the data processor. On Claude Models on Google Cloud (Anthropic managed), that role belongs to Anthropic, and both arrangements can be obtained. On Claude Models on Google Cloud (Google managed) and on Amazon Bedrock, the cloud provider fills the role, and the provider's own retention and compliance policies describe the equivalent controls.